**Overriding environment variables when creating the Google Cloud client**

If an environment variable and a value passed at client creation disagree, the passed value wins. The beta SDK client for Claude Models on Google Cloud (Anthropic managed) therefore lets code target a specific project and workspace regardless of the shell. Go spells the settings `Project` and `WorkspaceID`. Java calls `.project()` and `.workspaceId()`, while Rust calls `.project()` and `.workspace_id()`. C# uses `GoogleCloudClientOptions.Project` and `GoogleCloudClientOptions.WorkspaceId`. TypeScript and PHP take `project` with `workspaceId`. The Python names are `project` and `workspace_id`:

```python
from anthropic import AnthropicGoogleCloud

client = AnthropicGoogleCloud(project="my-project-id", workspace_id="wrkspc_01AbCdEf23GhIj")
```